Fatima supports an engineering group whose internal service catalog requires a credential. The group's self-hosted Agent Proxy, the HTTPS proxy that runners and sessions connect through, has a credential for that host. While reviewing the setup, she assumes the credential is used only when a session runs a shell command, and that Claude's page fetches arrive at the catalog anonymously.

That assumption is wrong. The self-hosted Agent Proxy adds a host's credential to requests from Claude's WebFetch tool too, so a fetch of the catalog goes out with the credential attached.

If Fatima doesn't want that, listing the catalog in `deniedDomains` in Claude Code's sandbox settings won't help, since those lists apply to sandboxed shell commands. She can block the host at the proxy while runners stay under the runner egress rule, or turn the tool off by adding `WebFetch` to `permissions.deny` in the managed settings that reach her sessions.